The `skver_` prefix marks a version ID of a custom Agent Skill, a folder of instructions, scripts and resources that you upload through the Claude API. A full ID looks like `skver_01AbCdEfGhIjKlMnOpQrStUv`, and it is generated automatically, not chosen by the developer. In a Messages API request, the Skill's `version` field accepts such an ID or the value `"latest"`, which always resolves to the most recent version. Changing the Skill's files means creating a new version.